A shift supervisor at a commercial print shop knows that jobs lose time somewhere between order and delivery, but she lacks words for the different ways that time disappears. The process-optimization skill in Anthropic's Operations plugin, from the GitHub repository anthropics/knowledge-work-plugins, names five kinds of process waste in its "Identify Waste" step:

- **Waiting**: time spent in queues or waiting for approvals.
- **Rework**: steps that fail and need to be redone.
- **Handoffs**: each one is a potential point of failure or delay.
- **Over-processing**: steps that add no value.
- **Manual work**: tasks that could be automated.

When she describes her slow job flow, these are the categories that the skill tells Claude to look for. A proof sitting in a queue for sign-off falls under waiting, and a failed print run that must be repeated falls under rework.